A hotel's front desk supervisor has new documents on parking and breakfast hours, plus some outdated entries from last season. She wants the hotel's phone agent connected to the current material and separated from the old.

The agent is built on Synthflow, a service for AI voice agents, and the Synthflow connector in the Claude marketplace lets users organize knowledge bases from their assistant. To build one, it offers `create_knowledge_base`, then `add_knowledge_base_files` and `add_knowledge_base_item` for filling it. Linking is handled by `attach_knowledge_base_to_agent`, and unlinking by `detach_knowledge_base_from_agent`. Two tools remove things: `delete_knowledge_base_items` for items, and `delete_knowledge_base` for the knowledge base itself. The supervisor's stale entries match `delete_knowledge_base_items`. The listing states that destructive actions like deletions are clearly marked and confirmed.